Priya keeps a personal rule in Claude Code that waves through her database scripts, while her project has a rule that wants confirmation for the same commands. She still gets asked and suspects that her own rule is broken.

Both rules are `PreToolUse` hooks, handlers that Claude Code runs before a tool call executes. When several of them return a permission decision for the same tool call, the most restrictive decision applies. From strongest to weakest, the order is:

1. `deny`
2. `defer`
3. `ask`
4. `allow`

Priya's hook returns `allow` and the project's returns `ask`, so `ask` wins. Had a third hook answered `deny`, the call would have been refused regardless of the other two. To stop the prompts, she has to change the hook that returns `ask`, because an extra `allow` can't outrank it.